# The built-in browser in Claude Cowork

Claude Cowork includes its own web browser, which is part of the Claude Desktop app and is called the built-in browser. When a Cowork task involves a website, the browser appears in the side panel beside the task. There Claude opens sites, reads pages, clicks, types and fills in forms while the user watches, so nobody has to switch windows. A link in the task transcript opens in that same panel.

In what it can do on the web, the built-in browser matches Claude in Chrome, the extension through which Claude works inside a person's own Chrome browser. The difference is independence. The built-in browser doesn't rely on the user's browser, so it works whichever browser the user normally prefers.

Two locations matter for understanding it. The Cowork session runs in the cloud, while the built-in browser lives in the desktop app. Claude can therefore use the browser only while Claude Desktop is open and online. As long as that condition holds, the built-in browser is also available in Cowork on web or mobile, and a person who starts a task on desktop can keep steering it from Claude on the web or from Claude Mobile.

Availability depends on platform and plan. The built-in browser is rolling out gradually to Cowork in Claude Desktop for macOS, Windows and Linux (beta). It is offered on Pro, Max and Team plans, and on Enterprise plans where an owner has enabled it. Because the rollout is gradual, an eligible user who doesn't see it yet should check back in a few days.